**Does claude-haiku-4-5-20251001 take image input?**

*Still running an older Haiku. Planning to add photos. Must I upgrade? Full list of supported models, please.*

No upgrade is needed: `claude-haiku-4-5-20251001` supports Claude vision, the feature for sending images to Claude. The supported models, grouped by family, are:

- **Haiku:** `claude-haiku-5-5`, `claude-haiku-4-5-20251001`
- **Sonnet:** `claude-sonnet-5-6`, `claude-sonnet-5-5`, `claude-sonnet-5`, `claude-sonnet-4-6`
- **Opus:** `claude-opus-5-6`, `claude-opus-5-5`, `claude-opus-5`, `claude-opus-4-8`, `claude-opus-4-7`, `claude-opus-4-6`, `claude-opus-4-5-20251101`
- **Fable:** `claude-fable-5-2`, `claude-fable-5-1`, `claude-fable-5`
- **Mythos:** `claude-mythos-5-2`, `claude-mythos-5-1`, `claude-mythos-5`, `claude-mythos-preview`

If you move off Haiku 4.5 later, any model ID in that list, such as `claude-haiku-5-5` or `claude-sonnet-5-6`, also accepts images.